Copy-pasted handlers are multiplying in an aquarium's internal tool for its feeding-schedule agent: one set for groups of supplier logins, another for single logins. The developer suspects that one generic class could serve both.

It nearly can. In Claude Managed Agents (beta), the group is a vault and each secret inside is a credential. The two resources offer the same six operations: create, list, get, update, delete and archive. A shared class only has to switch its base path between `/v1/vaults` and `/v1/vaults/{vault_id}/credentials`.

Credentials add a seventh operation that vaults lack. McpOauthValidate validates an MCP OAuth credential:

```http
POST /v1/vaults/{vault_id}/credentials/{credential_id}/mcp_oauth_validate
```

That method belongs on the credential subclass alone. The shared class is also a good place to set `anthropic-beta: managed-agents-2026-04-01`.